A veterinary clinic's appointment system has been developed by a rotating cast of freelancers, and the owner's new developer wants an agent session to begin with that code in place. The repository isn't on GitHub.

In self-hosted Claude Managed Agents, the developer adds a `github_repository` resource when creating the session, giving the repository's HTTPS URL and an access token. Despite its name, this resource type is used for any Git host, provided the host has been allowed on the server.

The freelancers matter here. Anyone who can commit to a repository can instruct the agent through the skills in its `.claude/skills` directory. Before attaching the repository, the developer should check who can commit, since a former contractor who still has commit rights could direct the agent that way.